An operations coordinator, Amara, needs to rename a Claude project's stage label, drop an outdated sponsor label, and leave the region label alone, all in a single update.

Update Project Tags (Claude Admin API, beta for eligible Claude Enterprise organizations) handles this through its `tags` body parameter, a map of changes naming up to 64 tag keys. A string between 1 and 256 characters sets or replaces a key's value, `null` removes the value, and any key not mentioned keeps what it has. An empty map, `{}`, leaves the project unchanged.

Amara's request body:

```json
{
  "tags": {
    "stage": "launch",
    "sponsor": null
  }
}
```

Here `stage` becomes `launch`, `sponsor` is removed, and `region` is untouched because it doesn't appear. Clearing a tag takes `null`, since a string value must be at least one character long.